When the name of a type or member in the Claude C# SDK is unknown, dumping members with a `dotnet run` reflection probe is the slow route, because its first compile takes long. Writing the code and compiling is faster: a mistaken member produces `CS1061: 'X' does not contain a definition for 'Y'` in seconds. Candidate names come from searching the installed NuGet assembly, with `<term>` replaced by the search word:

```bash
strings ~/.nuget/packages/anthropic/*/lib/*/Anthropic.dll | grep -i <term>
```